A developer asks Rafael, who looks after a shared Linux build server, whether she can point Claude Desktop at it. Rafael expects a request for root access or a package to install, and he wants to know what he is approving.

Claude Desktop's SSH sessions run Claude Code on a remote machine. By default, Desktop installs two programs there: Claude Code and a helper, named `server` on Linux and macOS. They go into `~/.claude/remote/` for each user that Desktop logs in as. Installing and starting them requires no `sudo`, and both run as that login user.

Since the programs run under that account, Rafael's review focuses on it. He checks what rights the user has on the remote machine, including any `sudo` rules that apply to it.